`"use_cache": false` is the setting that makes the Claude API's web fetch tool skip its cache and retrieve fresh content. It needs `web_fetch_20260309` or a later version such as `web_fetch_20260318`. Without it, the tool caches results automatically for better performance and fewer redundant requests, so a result may lag behind the live page. The caching rules may change over time. Bypassing the cache adds latency. Microsoft Foundry deployments hosted on Azure support only `web_fetch_20250910` and have no cache bypass.

```json
{
  "tools": [
    {
      "type": "web_fetch_20260309",
      "name": "web_fetch",
      "use_cache": false
    }
  ]
}
```